# Pin or replace? Choosing OpenTelemetry packages for a TypeScript app that streams Claude responses

An application that traces the Anthropic TypeScript SDK and ships spans through `@opentelemetry/exporter-trace-otlp-http` faces a version conflict if it also depends on `@opentelemetry/sdk-trace-node`. Starting with 0.300.0, the exporter requires a release of `@opentelemetry/api` newer than that package permits. The symptom is a failed import: "Named export 'SeverityNumber' not found".

**Pin when you want to keep `@opentelemetry/sdk-trace-node`.** Hold the exporter below the conflicting version:

```bash
npm install @opentelemetry/exporter-trace-otlp-http@"<0.300"
```

**Replace when you want the latest exporter.** Remove `@opentelemetry/sdk-trace-node` and install `@opentelemetry/api`, `@opentelemetry/sdk-trace`, `@opentelemetry/context-async-hooks`, and `@opentelemetry/core` in its place. Then set up the tracer provider, the object that creates spans and passes them to the exporter, and register it before the first call that you want traced.

| Goal | Exporter version | `@opentelemetry/sdk-trace-node` |
| --- | --- | --- |
| Keep the current package | Below 0.300 | Stays |
| Use the newest exporter | Latest | Replaced by four packages |

**A separate choice: how to read streams.** Once export works, a team may enable content mode, which includes prompts and responses in spans, with `ANTHROPIC_OPEN_TELEMETRY_TRACES_CONTENT_MODE=content`. A streamed request's `anthropic.messages.create` span contains the model response only if the code reads the stream with `messages.stream()`, so a missing response points to the reading method. Sibling services in other languages use `Messages.NewStreaming()` in Go, `messages().createStreaming()` in Java, `Messages.CreateStreaming()` in C#, `messages->createStream()` in PHP, or `create_stream(params).accumulate()` in Rust.